**Reference: Markers and Flags in product-legal Setup**

The cold-start-interview skill in Anthropic's claude-for-legal repository writes the product-legal plugin's configuration to `~/.claude/plugins/config/claude-for-legal/product-legal/CLAUDE.md`. Several markers show the state of an answer.

**`[DEFAULT]`** appears after the quick start path. On that path Claude asks only about product area and Part 0 (role, practice setting and integrations), so the launch review framework, risk calibration, marketing claims posture and all other fields receive defaults. Running `/product-legal:cold-start-interview --full` completes the whole interview later, and `/product-legal:cold-start-interview --redo <section>` revisits one part.

**Placeholders and gaps** should exist only by the user's choice. When asked for an upload such as seed launch review docs, PRDs or tracker links, the user can paste the contents, share a file path or say "skip for now." Claude is told to wait for that reply instead of queuing another question, and to flag a skip as a gap. Before writing the profile, Claude lists every skipped or placeholder answer and offers to fill them; silent gaps are not allowed.

**`[PENDING]`**, distinct from `[PLACEHOLDER]`, marks unanswered fields in a paused setup. Saying "pause," "stop" or "let me come back to this" produces a partial configuration with this comment at the top:

```
<!-- SETUP PAUSED AT: [section name] — run /product-legal:cold-start-interview to resume -->
```

On the next run, Claude offers to pick up there or start over, without repeating answered questions.

**`[premise flagged — verify]`** is raised during the interview. Claude sanity-checks legal facts the user states where it can, including rule citations, statute numbers, case names, deadlines, thresholds, jurisdictions and registration numbers. A conflict with its understanding or with a pasted document gets this tag and a request to confirm, because an error in CLAUDE.md would carry into every future output.